Omar has a shell script that inspects what Claude Code is about to do, and his team wants to move the same logic into a small web service. He needs to know how event data reaches each version and how each one answers.

Both are hook types in Claude Code. A hook is a handler that runs automatically at a specific point in a session, and it receives JSON context about the event.

His script is a command hook. It reads the JSON data from stdin and communicates its results through exit codes, stdout, and stderr. The web service would be an HTTP hook. It receives the same JSON as the body of a POST request and communicates its results through the HTTP response body.

Since the input JSON is identical, the change for Omar is in the transport: where the data is read from and where the result is written.